Mei coordinates volunteers for a food bank and has one weekend of a developer's time to improve the sign-up page. She needs to tell serious problems from cosmetic ones.

The report template of the design-critique skill, part of the Design plugin in Anthropic's anthropics/knowledge-work-plugins repository, puts usability findings in a table with a severity for each. Severity is Critical (red), Moderate (yellow) or Minor (green):

```markdown
### Usability
| Finding | Severity | Recommendation |
|---|---|---|
| [Issue] | 🔴 Critical / 🟡 Moderate / 🟢 Minor | [Fix] |
```

Consistency issues have a different table, which names the element concerned and has no severity column:

```markdown
### Consistency
| Element | Issue | Recommendation |
|---|---|---|
| [Typography/spacing/color] | [Inconsistency] | [Fix] |
```

Mei can hand the developer the Critical rows first, each already paired with a recommended fix.